**Annotated log: reading a cited stream event by event**

A support-search service streams answers from the Messages API of the Claude API with citations enabled. Its retrieval-augmented generation (RAG) pipeline currently sends a found article as a plain text document. The log shows the order of events for a block that receives a citation.

```sse
event: content_block_start
data: {"type": "content_block_start", "index": 0, ...}

event: content_block_delta
data: {"type": "content_block_delta", "index": 0,
       "delta": {"type": "text_delta", "text": "According to..."}}

event: content_block_delta
data: {"type": "content_block_delta", "index": 0,
       "delta": {"type": "citations_delta",
                 "citation": {
                     "type": "char_location",
                     "cited_text": "...",
                     "document_index": 0,
                     ...
                 }}}

event: content_block_stop
data: {"type": "content_block_stop", "index": 0}
```

1. `content_block_start` opens block 0.
2. The first `content_block_delta` has the delta type `text_delta` and adds words to that block.
3. The second event has the same name and the same `index`. Its `delta.type` is `citations_delta`, and its `citation` key holds exactly one citation object. A block with two citations takes two of these deltas. The client adds each one to the `citations` list of the current `text` block.
4. `content_block_stop` closes the block. Its citation events have arrived by this point, because they fall between the start and stop events.

The client is assembling the structure of a cited response: several `text` blocks, in which a claim such as "the sky is blue" has a `citations` list and a connector such as " and " has none.

The team also has another input option for its pipeline. The Claude API accepts RAG search results as first-class content blocks, which come with citation support.